To let Claude use your Google calendar in a particular conversation, open the **+** menu at the message box's lower left and look under **Connectors** or **Plugins** for the **Google Calendar** entry, then turn it on. This step is separate from connecting your account. Connecting happens a single time in connector settings, and afterward the Google Calendar connector is usable in whichever conversations you enable it for.